**Wait first, then read the accumulated message (async Java streaming)**

Because asynchronous streaming in the Anthropic Java SDK does not block the current thread, code placed after `subscribe()` has to wait before it asks for the final `Message`. Chaining `.onCompleteFuture().join()` provides that wait. Meanwhile each Claude API event is recorded from within the subscription callback by a `MessageAccumulator`, whose `message()` method is called last.

```java
MessageAccumulator acc = MessageAccumulator.create();

client.async().messages()
    .createStreaming(params)
    .subscribe(event -> acc.accumulate(event).contentBlockDelta().stream()
        .flatMap(deltaEvent -> deltaEvent.delta().text().stream())
        .forEach(textDelta -> IO.print(textDelta.text())))
    .onCompleteFuture()
    .join();

Message message = acc.message();
```